A dental-supply wholesaler's catalog-search helper is moving from signed AWS requests to a simple secret key, because the vendor plugin that calls it accepts only a token. The role already allows sending messages on Claude Platform on AWS, so the developer wonders what else the switch requires.

A principal that authenticates with an API key (a bearer token) rather than AWS SigV4 needs `aws-external-anthropic:CallWithBearerToken`. This is an authentication-layer IAM permission: it covers how the caller signs in and maps to no route. It therefore has to be granted alongside the route-mapped actions for whatever the key holder should call. For a helper that sends messages and counts tokens, the set is:

```text
aws-external-anthropic:CallWithBearerToken
aws-external-anthropic:CreateInference
aws-external-anthropic:CountTokens
```

`CreateInference` authorizes `POST /v1/messages`, and `CountTokens` authorizes `POST /v1/messages/count_tokens`.